The Python function `handle_server_tool_conversation` wraps a Claude Messages API turn that uses server tools. It begins with one user message and no container, then resends with the same `tools` until `stop_reason` is something other than `pause_turn` or `max_requests` calls have been made. Requests that enable Resumable Messages (beta) need a resumption token instead.

```python
def handle_server_tool_conversation(client, user_query, tools, max_requests=5):
    messages = [{"role": "user", "content": user_query}]
    container_id = None
    for _ in range(max_requests):
        response = client.messages.create(
            model="claude-opus-5-6",
            max_tokens=4096,
            messages=messages,
            tools=tools,
            container=container_id,
        )
        if response.stop_reason != "pause_turn":
            return response
        messages.append({"role": "assistant", "content": response.content})
        if response.container:
            container_id = response.container.id
    return response


response = handle_server_tool_conversation(
    client,
    "Use the code execution tool to find the 1,000th prime number.",
    [{"type": "code_execution_20250825", "name": "code_execution"}],
)
```